**`allowUnsandboxedCommands` in the TypeScript Agent SDK**

`allowUnsandboxedCommands` is a boolean field of `SandboxSettings`, passed as the `sandbox` option of `query()` in the TypeScript Agent SDK. It lets the model request to run a command outside the sandbox, and its default is `true`. While it is `true`, the model can set `dangerouslyDisableSandbox` in its tool input. The request then falls back to the permissions system.

```typescript
options: {
  sandbox: { enabled: true, allowUnsandboxedCommands: true }
}
```